Weekly check-ins with pilot teams are a Phase 2 pro-tip in Anthropic's Claude adoption roadmap for financial firms. Pilot teams surface edge cases fast, and the roadmap wants firms to hear about them while they are fresh and in time to course-correct before a wider rollout. Demoing wins to adjacent teams is another pilot-phase action it lists. Expected signs at this stage include measurable time savings, champions building and scheduling custom skills, and pull from other teams.